A redesigned Claude project, in beta on Team and Enterprise plans since Anthropic's November 30, 2026 announcement, accepts requests and fixes as they occur to the user. Claude sorts each one into its own thread, a separate line of work inside the project, and runs the threads in parallel. Later work builds on what the project already knows, so earlier decisions carry forward. The user sees in one place what is finished and what needs their attention.